Product descriptions for a furniture wholesaler are to be generated by a PHP worker that reaches Claude through Amazon Bedrock. The ticket says to use Claude Opus 5.6, and the developer needs the right client and model string.

The client is `Anthropic\Bedrock\MantleClient`, the Anthropic PHP SDK's class for the Messages-API endpoint on Bedrock. It takes the region as `awsRegion:`, and model IDs carry an `anthropic.` prefix. The ticket's model has to change, though: Claude Opus 5.6, Claude Sonnet 5.6, Claude Fable 5.2 and Claude Mythos 5.2 are not on this client. Claude Opus 5.5 is addressed like this:

```php
use Anthropic\Bedrock\MantleClient;

$client = new MantleClient(awsRegion: 'us-east-1');

$message = $client->messages->create(
    model: 'anthropic.claude-opus-5-5',
    maxTokens: 16000,
    messages: [
        ['role' => 'user', 'content' => 'Describe an oak dining table that seats six.'],
    ],
);
```

AWS credentials come from the environment, which needs `composer require aws/aws-sdk-php`.